Priya maintains an MCP server for her company's build system and wants a nightly job to authenticate with no person at the keyboard. A search turns up SEP-1046, "Support OAuth client credentials flow in authorization", and she starts copying its wording into her design document as hard requirements.

SEP-1046 is a Standards Track proposal for the Model Context Protocol (MCP), created on 2025-07-23 by Darin McAdams. Its status is Final, and it is preserved as a historical record of the design as accepted. Protocol changes made after finalization do not appear in it. Priya can read SEP-1046 to understand why the OAuth client credentials flow was proposed and what trade-offs were made, but the requirements that her server must meet come from the current MCP specification and its changelog, which are authoritative.